A vulnerability-scanning service puts an Anthropic Verification Portal link into its welcome email. Most customers read the message the next morning and report that the link is dead.

The cause is the link's lifetime. An enrollment link, which lets an end customer connect its user profile to its own Anthropic organization, stays valid only until the `expires_at` time in the Claude API response. That is roughly an hour after creation, so a link generated in advance and left in an inbox is likely to have lapsed.

The fix is to generate it at the moment of need. The service can add a button to its dashboard, and when the customer clicks it, the backend calls `POST /v1/user_profiles/{id}/action_urls` with `action.type` set to `enroll_end_user` and presents the returned `url`. The welcome email can point to that dashboard button.